# Code review: a setup script for a Claude Code plugin

The submitted script:

```shell
claude plugin install formatter@my-marketplace > /dev/null 2>&1
claude plugin enable formatter@my-marketplace > /dev/null 2>&1
echo "formatter ready"
```

**Comment 1: a refusal goes unseen.** If `installed_plugins.json`, Claude Code's file of install records, holds a record that this version can't read, `claude plugin install` refuses and prints `Plugin "<name>" was not installed:` followed by the explanation. `uninstall` and `update` refuse in the same way, with `was not uninstalled:` and `was not updated:`. `claude plugin list` shows the same text as a `Note:`.

**Comment 2: use `--json`.** On any of those three commands, `--json` produces a result line with the same `message` and `failureCode: "install_records_unreadable"`. Match on that code:

```shell
result=$(claude plugin install formatter@my-marketplace --json)
if echo "$result" | grep -q install_records_unreadable; then
  echo "$result"
  exit 1
fi
claude plugin enable formatter@my-marketplace
```

**Comment 3: stop discarding output after a success.** `claude plugin install`, `enable`, `disable` and `claude plugin marketplace add` can print their success line and then warn that a settings file `does not load (...), so Claude Code ignores the whole file`. The command itself worked. The named file has an error, though, and until it is fixed Claude Code ignores everything in it, including whatever the command just wrote. The revision above leaves the output of `enable` visible.

**Comment 4: tell users what to do with that warning.** They should correct the error named in the parentheses, and run the command again if its change is no longer in the file. If a newer Claude Code wrote the file, they should update Claude Code instead.